**Keeping `speed` on your own retry: two requirements**

`speed` may stay on a retry that you write after a Claude API refusal only if you have fast mode on the fallback model, the model receiving the second attempt. The retry also has to include any beta that fast mode needs. Where you lack fast mode on the fallback model, delete `speed`, and the retry runs at standard speed.